Clinical Trial Forecast, Anthropic's skill for estimating a registered trial's probability of success, has three setup requirements apart from the user's own files. It needs Claude Science running on Linux; macOS is untested and Windows is not supported. It needs Delegation, a setting in the session settings menu, turned on. It also needs Python 3 with the packages numpy, scipy and pandas.